Claude stays oriented across extended sessions by making steady advances on a few things at a time rather than attempting everything at once, a strength of its latest models in guidance covering Claude 4.6 and later among others. Developers can reinforce this by asking outright that Claude track how far it has come and concentrate on incremental work. Anthropic lists this request among its state management best practices as emphasizing incremental progress.